A museum's digitization team runs a long job that writes catalog captions through the Claude API. The developer loads the token from her `ant` CLI login into an environment variable once, at the start, and wonders whether it will last to the end.

She shouldn't count on it. The OAuth token printed by `ant auth print-credentials` is short-lived, and nothing refreshes it automatically once it is passed through an environment variable. A long-running script has to run `print-credentials` again before expiry. The command refreshes the token itself when needed, so repeating it is enough. If her job can be split into chunks, she can reload ahead of each one:

```sh
set -a; eval "$(ant auth print-credentials --env)"; set +a
python my_script.py
```

Each run of `my_script.py` then begins with a current `ANTHROPIC_AUTH_TOKEN`, and each chunk must finish within that token's life.